**Q: I ran `/context` in Claude Code and it printed a line about exceeding a token limit. What kind of problem is that?**

It is a request error. The output of the `/context` command can include a line in this form:

```
Context exceeds the ...-token limit by ... tokens
```

The first placeholder stands for the token limit, and the second for the number of tokens by which your context goes over it. Claude Code files this message in the same category as `Prompt is too long` and `Context limit reached · /compact or /clear to continue`, which are also request errors. It is not listed among the network, authentication or server errors.